**Letting a TypeScript agent search the Claude Code documentation**

To have an agent look up a topic in the Claude Code documentation and return what it finds, point it at `https://code.claude.com/docs/mcp`, a Model Context Protocol (MCP) server reached over HTTP. With the Claude Agent SDK for TypeScript, the loop iterates over `query()` and logs the message whose `type` is `"result"` and whose `subtype` is `"success"`. The connection itself is an entry in `mcpServers` with `type: "http"`.

```typescript
import { query } from "@anthropic-ai/claude-agent-sdk";

for await (const message of query({
  prompt: "Explain Claude Code hooks using the docs MCP server",
  options: {
    mcpServers: {
      "claude-code-docs": { type: "http", url: "https://code.claude.com/docs/mcp" }
    },
    allowedTools: ["mcp__claude-code-docs__*"]
  }
})) {
  if (message.type === "result" && message.subtype === "success") console.log(message.result);
}
```